MCP Sampling, the deprecated (as of protocol version `2026-07-28`) Model Context Protocol feature for servers to request model generations via clients, **SHOULD** always have a human in the loop who can deny sampling requests. The reasons are trust, safety and security. Applications **SHOULD** also do three things:

- Provide UI that makes reviewing sampling requests easy and intuitive.
- Let users view and edit prompts before they are sent.
- Present generated responses for review before delivery.